# Four files behind your own MCP tunnel certificates

A Claude Enterprise MCP tunnel that uses your own certificates depends on four pieces of key material, and each has its own handling rule. These rules cover certificates that you issue. When the setup component issues the server certificate, your job is to check that renewal runs instead.

**`ca.crt`** is the certificate of your certificate authority (CA). The CA must be dedicated to the tunnel and meet the CA certificate requirements. This file goes to an Owner or Primary Owner, who opens the tunnel's page from **Organization settings > Tunnels** in claude.ai and uses **Add certificate**. Adding a CA takes OpenSSL 3 as well as the Owner. Requests fail unless the CA is active on the tunnel, so it is added before any certificate from it is deployed, followed by a 1-minute wait because a new CA can take time to apply.

**The CA key** stays secret. The Owner is sent `ca.crt`, not the key.

**`tls.crt`** is the server certificate that the CA issues. It must carry a `DNS:` entry for each route's hostname or for the wildcard of your tunnel domain. List the entries with:

```bash
openssl x509 -in tls.crt -noout -ext subjectAltName
```

**`tls.key`** is the key that belongs to `tls.crt`. This command compares the public key in the certificate with the one derived from the key file:

```bash
[ "$(openssl x509 -in tls.crt -noout -pubkey)" = "$(openssl pkey -in tls.key -pubout)" ] && echo "key matches"
```

A pass requires two things: the output `key matches`, and no passphrase prompt along the way.